**Voyage embeddings: dot product or cosine similarity?**

Either one works, and they are equivalent. A reference answer in the evaluation set of the Claude Cookbook's Retrieval Augmented Generation (RAG) guide, published July 2, 2024, states that Voyage AI embedding vectors are normalized to length 1. For two vectors that both have length 1, the dot product and the cosine similarity give the same result, so the choice between them does not change how similar two Voyage embeddings appear. An embedding is the vector of numbers that represents a piece of text, and that guide builds its basic RAG system from Voyage AI embeddings held in an in-memory vector database. The equivalence depends on the normalization, which the reference answer states for Voyage embeddings specifically.